**Q: Building a dropdown for Claude's effort level in an internal Java tool. What's the complete list of values, and is there anything above high?**

Five constants exist in the Java SDK, and two of them rank above `HIGH`:

- `OutputConfig.Effort.LOW`
- `OutputConfig.Effort.MEDIUM`
- `OutputConfig.Effort.HIGH`
- `OutputConfig.Effort.XHIGH`
- `OutputConfig.Effort.MAX`

The selected constant goes to the `OutputConfig` builder, and the result goes to `.outputConfig(...)` on the Claude API request builder, which has no direct `.effort()` method:

```java
.outputConfig(OutputConfig.builder().effort(OutputConfig.Effort.HIGH).build())
```

One combination needs care if the tool can also turn thinking off. Claude Opus 5 returns a 400 when `ThinkingConfigDisabled` is paired with `XHIGH` or `MAX`, and accepts it at `HIGH` or lower. Claude Opus 5.5, Claude Opus 5.6 and Claude Sonnet 5.6 reject `ThinkingConfigDisabled` at all five levels.